Priya maintains a help-desk bot that answers from her company's internal manuals. She wants another model to grade a hundred test answers, but her first attempt returned loose paragraphs that she had to read one by one.

The Claude Cookbook guide "Retrieval augmented generation" (published July 2, 2024) shows a format that fits. In its end-to-end evaluation, a judge model compared each Generated Answer with a Correct Answer, the reference for that question. The recorded run had Claude 3 Haiku generating and Claude 3.5 Sonnet judging. The judge gave its reasoning in `<explanation>` tags and a true or false verdict in `<is_correct>` tags:

```
<content>
<explanation>The Generated Answer is correct. ...</explanation>
<is_correct>true</is_correct>
</content>
```

With replies like this, Priya's script can count verdicts, and she can read the explanation behind any result that surprises her.